**Q: Planning our cutover. Should we scrub the old Claude Opus 4.8 thinking blocks from open agent sessions before sending them to `claude-fable-5-2`, since they came from a different model?**

There's no need. Claude Fable 5.2 reads thinking blocks from earlier Claude Opus 4.8 turns, so a session that moves onto `claude-fable-5-2` retains the reasoning that it had built up.

After the switch, your tool-use loop has a rule to follow. That loop is the cycle in which Claude requests a tool, your code runs it and you return the result. Each time you send tool results to Claude Fable 5.2, include the `thinking` blocks exactly as you received them. An empty `thinking` block counts too, and it goes back unchanged like the others.